The default rule for `eager_input_streaming` in the Claude API has two conditions: the request is streamed, and it defines user-defined tools. When both hold, set `eager_input_streaming: true` on each of those tools so that their input streams without buffering. A request counts as streamed if it uses `client.messages.stream(...)`, passes `stream=True`, or runs through the tool runner (beta) with streaming on. The rule does not apply to a client that has no way to handle invalid JSON.